Beatriz is a solo developer who wants to ship a small tool that runs inside Zoom, but she has no wish to keep an always-on server running for it. She is looking for working code to learn from.

The zoom-apps-sdk skill in the Zoom plugin (anthropics/knowledge-work-plugins) has a path for serverless deployment of a Zoom App. It points to Zoom's sample repository zoomapps-serverless-vuejs, at github.com/zoom/zoomapps-serverless-vuejs, which shows a Firebase pattern.

The skill puts one step ahead of the sample: read `examples/quick-start.md` first to understand the base pattern. That quick start is a complete Express plus SDK Hello World app. Once Beatriz knows how the standard version fits together, she can move on to the Firebase sample.